**Asking Claude for the exact time with a date and time tool**

Suppose a user asks for the exact time and the application has a function that can supply it. A Python program using the Claude API handles this in two moves. It appends the question to an empty list as a message with the role `user`. It then sends that list together with the function's JSON schema, stored in `get_current_datetime_schema`, so that Claude knows the function is available. Both go to `client.messages.create()`, with the schema placed in the `tools` list and the model name in the variable `model`.

```python
messages = []
messages.append({
    "role": "user",
    "content": "What is the exact time, formatted as HH:MM:SS?"
})

response = client.messages.create(
    model=model,
    max_tokens=1000,
    messages=messages,
    tools=[get_current_datetime_schema],
)
```